Sofia's support tool stores the current session ID for every open chat. After a user runs `/clear`, her database holds a wrong value. She first copied `session_id` from the reset notice, then tried `new_conversation_id`, and neither matched the new session.

The notice is the Python Agent SDK's `ConversationResetMessage`, emitted when a conversation is replaced without ending the connection (Python Agent SDK 0.2.137 or later). Its `session_id` is the ID of the session that was reset, which makes it the old one. Its `new_conversation_id` is an opaque identifier for the fresh conversation and is separate from the new `session_id`.

The value Sofia wants is in the `ResultMessage`, the final result message, of the `/clear` turn:

```python
def new_session_id(result):  # the ResultMessage of the /clear turn
    return result.session_id
```